A finance software team is pausing a seasonal tax-preparation feature until next spring. The engineering manager wants its API key switched off in the meantime and available again when the feature returns.

The Claude API's Organization endpoints have a pair of actions for this. Disable API Key turns a key off until it's enabled again:

```
POST /v1/organizations/api_keys/{api_key_id}/disable
```

Enable API Key turns a disabled key back on:

```
POST /v1/organizations/api_keys/{api_key_id}/enable
```

Both are POST requests, with the key's ID in place of `{api_key_id}`. The manager disables the key now and enables the same key in spring. The separate `/revoke` action would be the wrong choice here, because it turns a key off for good and can't be undone.